**A teammate says we should adopt Claude "user profiles." Who is that feature actually for, and what would we gain?**

It is for organizations that operate a platform or gateway, or that resell Claude API access. User profiles, launched on October 20, 2026, let you tell Anthropic which of your end customers each API request is for. The gain shows up in safety enforcement: once requests are attributed to customers, an enforcement action can apply to one end customer instead of your whole organization. If you serve 300 customers and one of them draws an action, it can fall on that customer alone. The feature came with new `/v1/user_profiles` endpoints, which the SDK and the `ant` CLI supported at launch.